**One large speaker and a strip of thumbnails**

A layout that features whoever is speaking can use different quality levels for different tiles. In the custom video guide of the partner-built Zoom plugin for Claude, the active speaker gets 1280 by 720 at quality 4, while the other participants get 160 by 90 thumbnails at quality 1, laid side by side:

```javascript
const others = this.participants.filter(id => id !== this.activeSpeaker);
const thumbWidth = 160;
const thumbHeight = 90;

others.forEach((userId, index) => {
  stream.renderVideo(
    this.getStripCanvas(userId),
    userId,
    thumbWidth, thumbHeight,
    index * thumbWidth, 0, 1  // Lower quality
  );
});
```

Nothing is redrawn if the incoming speaker already holds the main view. This Zoom Video SDK example class is named `SpeakerView`.